Claude Tag, according to Anthropic, can manage work in the Slack channels that a team never had bandwidth for. The examples given are monitoring backlogs, triaging alerts and surfacing what needs a human to review. Anthropic's stated aim is that work which keeps getting pushed out can finally be completed, with @Claude handling it in those channels.